**New to Claude Code. Where do I browse plugins? I tried `/plugin` through `claude -p` and it told me it wasn't available.**

The plugin panel needs an interactive terminal session. Start Claude Code normally and type `/plugin`; the panel opens on its **Discover** tab. `/plugins` and `/marketplace` are aliases that do the same thing.

What you saw is the expected behavior for a `claude -p` run: there, Claude Code answers that `/plugin` isn't available in this environment. To install and manage plugins from a shell or script without the panel, use the `claude plugin` subcommands, which run outside a session.